**Q: If I set `input_tagging: user_messages` on the Claude apps gateway, the Bedrock guardrail only looks at what my developers actually typed, correct?**

Not quite. That value tells the gateway to add Amazon Bedrock input tags to text in `user` messages, and those messages can hold more than typed text. Claude Code adds text of its own to `user` messages, such as system reminders.

For that reason, run the configuration on a test gateway and check that ordinary requests aren't blocked before you set it on a gateway that developers use. The `input_tagging` key goes in the Bedrock upstream's `guardrail` block in `gateway.yaml` and requires Claude Code v2.1.316 or later on the gateway server.